**Every navigation is suddenly refused in staging. Our settings file has no policy entry. Connected?**

Probably. If the missing entry reaches the SDK browser toolset (beta) as `url_policy=None` in Python or `urlPolicy: null` in TypeScript, the SDK refuses each `navigate` to a URL. This fail-closed behavior is deliberate: an empty value from configuration can't silently leave URLs unchecked. Pass a real policy function to get navigation back.

TypeScript has a trap in the other direction. A value of `undefined` is treated as if you never passed the option, and with no policy the SDK checks no URL at all:

```typescript
new MyBrowser(backend, { urlPolicy: null });      // refuses navigate to any URL
new MyBrowser(backend, { urlPolicy: undefined }); // unset: URLs unchecked
```

`MyBrowser` is your driver class, and `backend` controls the browser.